A vendor that Marta's booking agent connects to has moved from fixed tokens to OAuth sign-in. Marta plans to edit the saved entry for that vendor and switch it from one kind of authentication to the other.

An update can't make that switch. In the Claude API (beta), Update a Credential (`POST /v1/vaults/{vault_id}/credentials/{credential_id}`) takes an `auth` object with new authentication settings for a credential stored in a vault. The object's `type` is one of `"mcp_oauth"`, `"static_bearer"` or `"environment_variable"`, and it has to match the type the credential already has, because a credential's type can't be changed.

Marta's existing credential is `static_bearer`, so the only `auth` shape she can send for it is this one:

```json
{"auth": {"type": "static_bearer", "token": "replacement-token"}}
```

Sending `"mcp_oauth"` is valid only for a credential that is already of type `mcp_oauth`.